**Can you walk me through an example of a hill-climb table showing a quality-versus-cost trade-off for a Claude app?**

Take an illustrative three-row status table from the `/claude-api hillclimb` loop. The baseline scores 0.62 on test at 19.8 s/turn. Round 1 adds a "when-to-search rule", and test climbs to 0.70. That gain has a price: tool calls rise to 4.2 (1.4×) and `$/run` reaches $2.97 (1.1×).

Round 2 sets `effort=medium` and scores 0.68, slightly under round 1 but above baseline. It is much cheaper and faster, with s/turn at 11.2, output at 310 tokens (0.6×) and $1.40 per run (0.5×). The ratios in parentheses are relative to baseline. These figures show how to read the table and are not measurements of a particular model.